The microphone chevron is a small control that Claude Desktop v1.25927.0 (2026-08-04) added next to the microphone button in the composer, the box where messages are written. It switches the voice input between dictation and voice mode, and the app keeps whichever one was chosen. The same release changed the microphone button itself, so that clicking it started dictation right away.